**Timeline: one week in the life of an expiring file**

This timeline follows a PDF stored with the Claude Files API and set to expire after seven days.

**At upload.** The request includes the form field `expires_in_seconds` with the value 604800. The field accepts integers from 3,600 (1 hour) through 7,776,000 (90 days). The API responds with `expires_at`, an RFC 3339 timestamp that appears on every file response; had the field been left out, `expires_at` would be `null`. This is the only moment to choose, since the expiration cannot be changed afterward.

**Days 1 to 7.** Messages requests reference the PDF by its `file_id`. If it is no longer wanted on day 3, `DELETE /v1/files/{file_id}` removes it ahead of schedule.

**At `expires_at`.** Any Messages request that points at the file now fails before inference. For an expired file, a content request to `GET /v1/files/{file_id}/content` returns a 404 error. The content also stops counting against the storage quota.

**Up to 30 days later.** The record outlives the content. `GET /v1/files/{file_id}` still returns the metadata, with `expires_at` in the past, and list responses still include the file. Code that builds a picker from a list should compare `expires_at` with the current time and hide expired entries. Sending `DELETE /v1/files/{file_id}` during this window clears the metadata at once.

**Behind the API.** Reaching `expires_at` does not guarantee that the bytes were erased at that instant. Expiration manages a file's lifecycle: the content can no longer be retrieved through the API, but it may be retained for a limited period for safety review before it is permanently deleted.